**Tool calls on my self-hosted worker run strictly one after another. Can I let them overlap?**

Yes, raise `max_concurrent_calls` (TypeScript: `maxConcurrentCalls`; Go: `MaxConcurrentCalls`) on `EnvironmentWorker`, the SDK helper that runs tools for self-hosted Claude Managed Agents (beta). The option caps how many of a session's tool calls run at the same time. Its default of 1 explains the serial behavior that you see.

Above 1, calls that come from different session threads run concurrently, so your tools must be safe to call concurrently. A single thread's calls stay serial unless the session has async tools.

To remove the cap entirely, use `None` in Python, `null` in TypeScript, or `-1` in Go.